A 404 error on reading a message in Enterprise Frontier Safeguards (EFS) on Claude Platform has a fallback that depends on who holds the bucket. A platform that holds it looks there for the message's Transcript. When the customer holds it, the customer does the review. Retrying doesn't help in two cases: an access token can't read a message in the organization that carries the customers' traffic, and no key or access token can read a message from a workspace that is or was linked to a user profile.